**Minutes: scoping a lease-summary feature on Claude Platform**

*Item 1: fit.* The product lead asked whether Claude can turn lease agreements into rows for a database. The engineer confirmed that extracting key information from legal documents and converting document information into structured formats are both sample uses of Claude's PDF support. Financial report analysis and help with translation are others, and the team noted them for later. Questions can address a PDF's text, pictures, charts and tables, so rent schedules and floor plans are in scope.

*Item 2: expectations.* The designer asked how floor plans are read. PDF support relies on Claude's vision capabilities and processes each page as an image. The limitations and considerations of other vision tasks therefore apply to these documents as well, and the team agreed to review them before launch.

*Item 3: platform.* The team wants the freedom to supply a PDF by URL, as base64-encoded data or by a Files API `file_id`, depending on the file. Three platforms list PDF support as stable with no restriction on source type: the Claude API, Claude Platform on AWS and Claude Models on Google Cloud (Anthropic managed). The engineer warned against confusing the last of these with the Google managed variant, which takes base64 sources only. The Claude API was chosen.

*Item 4: feature profile.* For the record, PDF support is eligible for zero data retention (ZDR). That eligibility is qualified, because restrictions apply to the models classed as Covered Models.

*Actions.* The engineer will build a prototype on ten sample leases, and the designer will draft the output columns.